Three input modes are available when submitting asynchronous transcription work to Zoom Scribe: `SINGLE`, `PREFIX` and `MANIFEST`. For storage, `S3` is the provider that the OpenAPI currently surfaces. Every such job must include `input`, `output` and `config`. These details define the shape of a batch-mode request to `POST /jobs`, as recorded by the Scribe skill of the partner-built Zoom plugin in the anthropics/knowledge-work-plugins GitHub repository.